A podcast network generates show notes overnight, and Diego is writing the alerting for that job. He planned to tell reasoning-related failures apart by HTTP status, but every one he triggers in testing comes back with the same code.

His job uses extended thinking on the Claude API, the deprecated setting that fixes a budget with `budget_tokens`. These five extended thinking errors are all 400 `invalid_request_error` responses, so the message text is what separates them:

- Extended thinking isn't supported on the model: migrate to adaptive thinking and effort.
- The budget isn't less than `max_tokens`, without interleaving: raise `max_tokens` or lower the budget.
- The budget is under the minimum: use 1,024 or more.
- The budget exceeds the context window, with the interleaved thinking beta: lower it to the window size or less.
- Tool use is forced: set `tool_choice` to `auto` or `none`.